Twice this year a project manager learned about a due date only days before the auditors arrived. He wants all the relevant dates in one place and asks what belongs there.

Anthropic's Operations plugin covers this in its compliance-tracking skill, under a component called the audit calendar. According to the skill, the audit calendar holds three kinds of entry. The first is upcoming audit dates and deadlines. The second is evidence collection timelines. The third is remediation deadlines. The calendar therefore covers more than the audit day itself: it also schedules the gathering of evidence and the fixing of shortfalls. The project manager can build his schedule around these three categories. The audit calendar sits beside the skill's other components, which are control inventory, evidence management and gap analysis.